**Lecture notes: following the data through a chain of tool calls**

A useful way to study tool use on the Claude API is to track one tool result and ask where it ends up.

**Path one: standard tool use.** Claude calls a tool, and the result is placed in Claude's context. Claude reasons about that result and only then issues the following call. One call is one round trip. Take a chain that reads a profile, looks up orders and checks inventory: three actions in sequence, three round trips, and every trip adds both latency and tokens. The profile and the order list now sit in context, although most intermediate data of this kind is never needed again.

**Path two: programmatic tool calling (PTC).** Here Claude writes a script in which tools are invoked as functions. The script executes in the code execution container, which Anthropic hosts. For each tool call the sequence is:

1. The script reaches the call and the container pauses.
2. The call is executed. It may be client-side, run by the developer's code, or server-side, run by Anthropic.
3. The result is handed to the running script. It does not enter Claude's context.

When the script ends, its final output is the only thing that returns to Claude.

**Consequence for cost.** Because intermediate results stay in the script, PTC's token cost follows the size of that final output. An order lookup that returns a very long list does not drive the token cost if the script reports one line about it. PTC therefore fits two situations: many tool calls in sequence, and bulky intermediate results that should be filtered before they reach the context window.